**Design Note: Live References Behind a Claude API Cost Plan**

The `/claude-api cost-optimize` workflow relies on a small set of Anthropic pages, and treats some as mandatory and some as optional.

Two pages are required before any saving is sized: the Pricing page and the platform guide "Optimizing for cost and intelligence". Measured per-model figures change with each model release, which is why they are fetched. For per-model prices the rule is absolute: read them from the Pricing page, and never substitute remembered rates.

These figures feed the shortlist, the report table that ranks cost levers (individual ways to cut spend). Its columns are `Lever | Type (free win / tradeoff) | Savings ceiling | Data source (measured / usage logs / code estimate)`. The design keeps each number next to its provenance, and the ceiling is given only in the unit tier that the project's data can back.

A third page is conditionally required. Anthropic's Preserved thinking page must be consulted as soon as the plan contains a lever that modifies conversation history, `system` or `tools`. It governs which history edits are valid, and the client-side prune recipes in the cost guide and the cookbook do not account for it.

The cookbook itself is fetched on demand, when the user wants the full write-up. Titled "Cost optimization on the Claude API", it is a runnable example that works through the whole workflow from start to finish, and it lives at `https://platform.claude.com/cookbook/cost-optimization-cost-optimization`.